In-house IP counsel reaches the bottom of a long patent memo about a new battery process and wants a clear set of choices for what to do next.

The `/ip-legal:fto-triage` skill in Anthropic's claude-for-legal ip-legal plugin, a first-look check for potentially blocking patents, ends with a next-steps decision tree built per the `## Outputs` section of the plugin's CLAUDE.md. The tree has five default branches: draft the X, escalate, get more facts, watch and wait, and something else. The skill calls these "a starting point, not a lock-in" and tells Claude to customize the options to what the triage just produced, so the branches for the battery process should reflect that memo's patents and open questions. Choosing among them belongs to counsel. In the skill's words, "The tree is the output; the lawyer picks."